Java is the one Anthropic SDK language with a single route for SPIFFE authentication to the Claude API. Its SDK takes no token provider, meaning code that fetches the JWT-SVID identity token from the SPIFFE Workload API, so a Java workload supplies the token from a file that the spiffe-helper sidecar keeps current. Point `ANTHROPIC_IDENTITY_TOKEN_FILE` at that file. All remaining SDK languages are free to use the file or a token provider.